In Linked billing, part of the Claude Platform OAuth beta, moving a customer to another organization means changing which of the customer's Claude organizations pays for the requests your app makes for them. The move has two parts: you unlink the customer, and then you link them again. Skipping the unlink doesn't work, because the approval page, where the customer authorizes your app, offers only the currently linked organization for as long as the existing connection stays active.